"Add a fourth slide," writes a scout leader after a trip-briefing app has produced a three-slide deck. The app's Go code sends that sentence alone as a brand-new request, with no link to the earlier work.

Continuing an Agent Skills conversation on the same container takes four things in the Anthropic Go SDK, all non-beta on `client.Messages.New`. Repeat the same `Skills` list, repeat the code execution tool, send the history (the original user message, `response.ToParam()`, then the new message), and set `OfContainers.ID` to the previous container id. That id is `""` when the response had no container, so check it first.

```go
next := anthropic.MessageNewParams{
    Model:     "claude-opus-5-6",
    MaxTokens: 16000,
    Container: anthropic.MessageCreateParamsContainerUnion{
        OfContainers: &anthropic.ContainerParams{Skills: skills},
    },
    Tools: []anthropic.ToolUnionParam{
        {OfCodeExecutionTool20260521: &anthropic.CodeExecutionTool20260521Param{}},
    },
    Messages: []anthropic.MessageParam{
        anthropic.NewUserMessage(anthropic.NewTextBlock("Create a 3-slide presentation on the canoe trip")),
        response.ToParam(),
        anthropic.NewUserMessage(anthropic.NewTextBlock("Add a fourth slide")),
    },
}
if response.Container.ID != "" {
    next.Container.OfContainers.ID = anthropic.String(response.Container.ID)
}
```